**A CA key that lives in the deployment should sign for nothing else**

When the key of a certificate authority (CA) is placed in a Claude Enterprise MCP tunnel deployment, access to `data/` (Docker Compose) or to the namespace's Secrets (Kubernetes) is enough to read it. That rules out your company CA. Make a fresh one for the tunnel only, starting in a directory that is new and empty:

```bash
(umask 077; openssl req -x509 -newkey ec -pkeyopt ec_paramgen_curve:secp384r1 \
  -pkeyopt ec_param_enc:named_curve -nodes -sha384 -days 1825 -keyout ca.key -out ca.crt \
  -config <(printf '%s\n' '[req]' prompt=no distinguished_name=dn x509_extensions=ca \
    '[dn]' 'CN=MCP Tunnel CA' '[ca]' basicConstraints=critical,CA:TRUE,pathlen:0 \
    keyUsage=critical,keyCertSign,cRLSign subjectKeyIdentifier=hash))
```

The outputs, `ca.key` and `ca.crt`, feed the option called "Your own CA".